No waiting period applies once Claude has finished processing a batch of Messages requests: the developer decides when it gets removed. An evaluation pipeline, for example, can retrieve its results and clean up the batch in the same run, well inside the storage window of up to 29 days from creation. Only batches still in progress need a cancellation beforehand. The Message Batches API call for the cleanup is `DELETE /v1/messages/batches/{batch_id}`, with the batch's ID in place of `{batch_id}`.